Three times now, the developer of a 3D-print farm's job manager has rephrased the same message: "I own this workspace and I authorize the command." The server still refuses the agent's call, and he suspects his wording is not emphatic enough.

Stronger wording may change nothing. In Claude Managed Agents (beta), the `auto` permission policy lets the server allow, deny, or ask about each tool call. Text posted in `user.message` events counts as your intent, and it can lead the server to allow a call that it would otherwise deny. That influence has a limit: the server evaluates some calls as high-risk no matter who asks.

Such a denial appears on the tool-use event with `evaluated_permission` set to `"deny"` and `reason_code` `"high_risk"` inside `evaluation`. The client cannot override it, and the session keeps running. For a tool whose calls he wants to decide himself, `always_ask` makes each one wait for his approval.